**Giving a team a shared tool in Claude Code through claude.ai**

Sushila Usman is an Owner of her company's Claude Team plan. Engineers keep pasting monitoring alerts into Claude Code, and she wants Claude to reach the monitoring service directly.

A claude.ai connector suits this. A connector is an MCP server added in claude.ai, and it becomes available in Claude Code for people whose active login is their claude.ai subscription. The setup happens on the web:

1. Add the server at claude.ai/customize/connectors. On Team and Enterprise plans, an Owner like Sushila can add servers for the organization.
2. Complete whatever authentication the server requires, also in claude.ai.
3. In Claude Code, run `/mcp` to see and manage it.

Someone connecting a tool just for themselves uses the same claude.ai/customize/connectors page and the same steps.